Paraphrase is not allowed in the evidence cells of these patent claim charts. Each quotation has to match the original document character for character, cuts are made at the boundaries of sentences, and any text that is left out is marked as an elision. This "Quote verbatim" instruction to Claude is the second action of the Map step in the patent workflow of `/claim-chart`, a skill in Anthropic's litigation-legal plugin.